Ambiguity that an eval's authors no longer notice can be surfaced cheaply by asking a capable model to go through tasks, rubric and a few graded transcripts for labels a reasonable person could dispute. The per-task version feeds a shortlist to human reviewers and does not replace them. Reliability also comes from upkeep in the manner of a test suite: adding production failure modes as cases, hardening or retiring saturated items and re-calibrating a drifting grader. Claude is told to recommend both practices, regardless of audit results, by `audit.md` in Anthropic's eval-audit-and-sweep skill.